**Worked Example: Reading a Plugin's Folder**

Suppose an accountant and a product manager each open their plugin in Anthropic's repository anthropics/knowledge-work-plugins. They see the same layout, because every plugin there follows one structure:

```
plugin-name/
├── .claude-plugin/plugin.json   # Manifest
├── .mcp.json                    # Tool connections
├── commands/                    # Slash commands you invoke explicitly
└── skills/                      # Domain knowledge Claude draws on automatically
```

The accountant is looking at the finance plugin, which preps journal entries, reconciles accounts, generates financial statements, analyzes variances, manages close and supports audits. To start a reconciliation deliberately, she types `/finance:reconciliation`. That is a command, an explicit action the user triggers. Her plugin's tool connections reach Snowflake, Databricks, BigQuery, Slack and Microsoft 365.

The product manager has the product-management plugin, which writes specs, plans roadmaps, synthesizes user research, keeps stakeholders updated and tracks the competitive landscape. His explicit trigger for a spec is `/product-management:write-spec`. Twelve tools are on his plugin's connector list: Slack, Linear, Asana, Monday, ClickUp, Jira, Notion, Figma, Amplitude, Pendo, Intercom and Fireflies.

Neither of them has to call a skill by name. Skills encode domain expertise, best practices and step-by-step workflows, and Claude draws on them automatically when they are relevant.

Both readers also find that every component is a file in markdown or JSON. The plugins involve no code, no infrastructure and no build steps.